**Before pressing Enter on a chat deletion**

Confirm two things first: explicit authorization to proceed, and a Compliance Access Key with the `delete:compliance_user_data` scope. The command below cannot be undone, and it takes the claude.ai chat's messages and attached files with it.

```bash
curl --fail-with-body -sS -X DELETE \
  "https://api.anthropic.com/v1/compliance/apps/chats/claude_chat_01H5CWunD7RpVJ5bHa8RCkja" \
  -H "x-api-key: $ANTHROPIC_COMPLIANCE_ACCESS_KEY" \
  -H "anthropic-version: 2026-10-21"
```

This request is Delete chat in the Compliance API for Claude Enterprise organizations. Only the URL differs for the other delete endpoints.